# From JSON body to HTTP headers

An agent on a self-hosted Claude Managed Agents server can identify itself to MCP servers with an agent identity token, a JWT that the server signs. The following `mcp_servers` list, written as plain JSON, uses both ways of requesting one. It assumes that the audience's `urls` in the server's settings cover both addresses.

```json
{
  "mcp_servers": [
    {
      "type": "url",
      "name": "search",
      "url": "https://mcp-gateway.example.com/search",
      "auth": {
        "type": "agent_token",
        "audience": "https://mcp-gateway.example.com"
      }
    },
    {
      "type": "url",
      "name": "billing",
      "url": "https://mcp-gateway.example.com/billing",
      "agent_token_header": {
        "audience": "https://mcp-gateway.example.com"
      }
    }
  ]
}
```

The `search` entry substitutes the token for a vault credential. The `billing` entry has `agent_token_header` where `auth` would be, since that MCP server should receive a vault credential and the token together. The resulting headers differ:

| Entry's field | `Authorization` carries | Where the token goes |
|---|---|---|
| `auth` | `Bearer <token>` | `Authorization` |
| `agent_token_header` | The vault credential | `Agent-Identity-Token`, with no `Bearer` prefix |
| Neither | The vault credential | Not requested |

Plain JSON appears here because the SDK defines neither `auth` nor `agent_token_header`. Sending the request as plain JSON is one route around that gap. The other is the SDK's extra-field mechanism, described for Python, TypeScript, Go, Java, PHP and Ruby: add the field to the MCP server entry as an extra field. Some SDK pages show extra fields only at a request's top level and not inside a list entry. In that case `mcp_servers` itself becomes the extra field, and the complete list above is its value.